**My export loop over the Compliance API chat list quits as soon as a page has fewer rows than `limit`. That's the normal way to spot the last page, right?**

Not on this endpoint. A page from `GET /v1/compliance/apps/chats` can hold fewer chats than the `limit` you asked for, and can even hold none, while `has_more` is true. A loop that stops on a short or empty `data` array can therefore miss chats.

Let `has_more` decide instead: keep requesting for as long as it is true. You will have a cursor to continue from, because `first_id` and `last_id` are set whenever `has_more` is true, even on an empty page. Pass `last_id` as `after_id` to request the following page.